Moving from one GoHighLevel location to another while working in Claude, or looking at resources held at the agency level, is handled by a dedicated skill in the MakeBox for GoHighLevel plugin. Two conditions apply: the agency-level resources must be authorized, and the switching happens only among permitted locations. The skill that covers this is makebox-ghl-agency.